**A dependency bot that only wants the breaking changes**

An engineering team runs an agent that has Claude read long changelog pages and list breaking changes. Each API response arrives stuffed with full page text that nothing downstream uses.

The agent relies on the web fetch tool's dynamic filtering, in which Claude writes and runs code to filter fetched content; it is available with Claude 4.6 and later models and Claude Mythos Preview. From `web_fetch_20260318` onward, `response_inclusion` controls whether those nested fetches appear in the response:

```json
{
  "tools": [
    {
      "type": "web_fetch_20260318",
      "name": "web_fetch",
      "response_inclusion": "excluded"
    }
  ]
}
```

With `"excluded"`, the nested `server_tool_use` and result block pairs are dropped, but only where a completed code execution call in the same response consumed the result. Direct fetches, and fetches from code execution calls that paused, still come back whole. Microsoft Foundry deployments hosted on Azure do not support the parameter.